Getting ready for a day of meetings means seeing who is invited to each one, digging up the email you have exchanged with them, and making sure there is somewhere to meet. Those steps span Google Calendar and Gmail, and they include reserving a conference room where one is missing. Claude can carry out all of them in the browser, once you are signed in to both sites, through the Claude in Chrome extension.